The `jurisdiction` argument of `find_standard_statement`, a Learning Commons Knowledge Graph call that looks up an academic standard, is what the k12-check-for-understanding skill uses for state standards. When a teacher names a state framework such as TEKS, SOL, OAS, CA or MA, the skill (in anthropics/k12-teacher-skills) has Claude add the argument below and work with that framework's own codes rather than a CCSS proxy.

```
jurisdiction="<state>"
```